# Worked example: a platform bills a customer's user profile in the Claude API

Suppose that a platform resells Claude API inference to a company and wants requests billed to that company's user profile, the record that names whom a request is for.

**Describing the customer.** The platform registers the company with `POST /v1/user_profiles`. For the kind of entity, `UserProfileExternalUserEntityType` offers `individual`, `business`, `non_profit` and `government`, and the platform states `business`. Reading the profile back, its engineer sees some fields of `UserProfileExternalUserDetails` set to `null`. That is expected: every field is present, and it stays `null` until the platform gives it a value. These details are the platform's own statements, which Anthropic does not verify.

**First request: HTTP 400.** The engineer sets `billing_policy.bill_to` to `"user_profile"` but names no profile. The API answers with `user_profile_required`. The fix is to name the profile to bill in a header:

```
anthropic-user-profile-id: {user_profile_id}
```

**Second request: HTTP 403.** With the header in place, the error becomes `user_profile_billing_not_authorized`. The engineer cannot learn the exact cause from the response, because it does not say which of two cases applies. The company may not have authorized the platform to bill it, or the authorization used by the request's credential may have ended. Both possibilities have to be considered.

**A separate task: the Verification Portal.** If the platform later wants to send the company to the Verification Portal, it uses the Create Action URL endpoint:

```
POST /v1/user_profiles/{user_profile_id}/action_urls
```

This call creates a link that takes the profile's end customer to that portal.